Diego took over an agent project from his co-founder at a catering company. Before asking Claude Code for a summary, he wants to know which files it will rely on, so he can be sure none were deleted.

The first step of the `wrap-up` skill in the GitHub repository anthropics/launch-your-agent is to read the state of the Claude Managed Agent build, and that state lives in `./my-agent/`, the folder created by the `/launch-your-agent` skill. The skill has Claude read six items there:

- `build-sheet.json`
- `IDS.env`
- `NEXT-DIRECTIONS.md`
- `outcome.md`
- `evals/`
- the existing `agent-overview.html`

Claude reads these before producing any part of the wrap-up, which then refreshes the overview page and recaps what was built. Diego can check the folder against this list and then type `/wrap-up`.